**Pacing many concurrent Zoom API calls**

An application that sends a high volume of simultaneous Zoom API requests can line them up and release them gradually. The loop below waits `minDelayMs` (100 by default) whenever the running count has reached the maximum, and the same delay follows every request it dispatches.

```javascript
if (this.running >= this.maxConcurrent) {
  await sleep(this.minDelayMs);
  continue;
}
```

That maximum comes from the constructor argument `requestsPerSecond = 10`, which acts as a concurrency cap, and `sleep` is a helper that waits the given milliseconds. The code is from `ZoomRateLimitedQueue`, the request queue that the Zoom plugin's rate-limiting guide (anthropics/knowledge-work-plugins) offers as Strategy 3.